# Decision guide: which compactions should a Claude Code `PreCompact` hook block?

Compaction replaces a conversation with a generated summary. The `PreCompact` hook event runs just before Claude Code performs a compact operation, and the hook's matcher selects which kind it responds to:

| Matcher | Fires for |
| :- | :- |
| `manual` | The `/compact` command |
| `auto` | Auto-compact when the conversation reaches the auto-compact window, and idle compaction |

**To stop a manual `/compact` and explain why,** match `manual`, write the reason to stderr and exit with code 2. The user sees the stderr text. This hook refuses while a marker file exists:

```json
{
  "hooks": {
    "PreCompact": [
      {
        "matcher": "manual",
        "hooks": [
          {
            "type": "command",
            "command": "bash -c 'if [ -f .hold-compact ]; then echo \"Delete .hold-compact first\" >&2; exit 2; fi'"
          }
        ]
      }
    ]
  }
}
```

**To block through structured output,** return JSON containing `"decision": "block"` instead of using exit code 2.

**To block automatic compaction,** match `auto`, but weigh the timing first. When Claude Code started compacting proactively, ahead of the context limit, a block skips the operation and the conversation carries on uncompacted. When the API has already returned a context-limit error and compaction is the recovery step, a block lets that error surface, and the current request fails.

**Fields to avoid.** Neither `systemMessage` nor `continue` works for this event, since Claude Code discards both from a `PreCompact` hook.